**Cloud session says no command sandbox is available**

*My Claude Code cloud session shows `its settings require a command sandbox, and none is available there`. Where is "there"? Do I fix something inside the cloud session?*

"There" is the Linux computer named in the message, and the work happens on that machine. Its settings call for a command sandbox, and it doesn't have one available. Take two steps in order:

1. Set up the sandbox prerequisites on the Linux computer that the message names.
2. Restart Claude Code on that same computer.

Check the message for the computer's name before you begin, so that you configure the right one. The restart is part of the fix, so don't stop after setting up the prerequisites.